An operations engineer at a freight broker works with temporary AWS credentials exported in his shell. He needs to change the description on a container of agent memories, and his team uses Claude Platform on AWS.

On that platform, the beta Update a Memory Store call goes to a regional AWS host. The curl request is signed with `--aws-sigv4`, passes his access key and secret through `--user`, and adds the session token and workspace ID as headers:

```bash
curl https://aws-external-anthropic.$AWS_REGION.api.aws/v1/memory_stores/$MEMORY_STORE_ID \
    -H 'Content-Type: application/json' \
    -H 'anthropic-version: 2026-10-21' \
    -H 'anthropic-beta: agent-memory-2026-07-22' \
    --aws-sigv4 "aws:amz:$AWS_REGION:aws-external-anthropic" \
    --user "$AWS_ACCESS_KEY_ID:$AWS_SECRET_ACCESS_KEY" \
    -H "x-amz-security-token: $AWS_SESSION_TOKEN" \
    -H "anthropic-workspace-id: $ANTHROPIC_AWS_WORKSPACE_ID" \
    -d '{}'
```

`$MEMORY_STORE_ID` is the memory store's `memstore_...` ID. He swaps `{}` for a body such as `{"description": "Carrier notes"}`. An archived store makes the request fail with HTTP status 400.